**Q: I've got the Claude Cookbook orchestrator sample working. What's worth adding next?**

The Claude Cookbook's Python recipe "Orchestrator workers" (December 19, 2024), in which an orchestrator LLM plans subtasks and worker LLMs perform them, proposes four enhancements:

1. Run the workers in parallel with `asyncio` for better performance, since the sample runs them one at a time.
2. Implement retry logic for workers that fail.
3. Add a synthesis phase, a step where an LLM combines the worker outputs.
4. Experiment with different orchestrator strategies, for example asking for more or fewer subtasks.

These are suggested next steps that you implement yourself. The sample already validates worker responses to catch empty or malformed ones.